**The `assets/` folder in a skill**

`assets/` is an optional folder in a custom skill for Claude. It stores templates, images and data files that Claude copies or fills in rather than reads for guidance. In a brand-guidelines skill, `SKILL.md` (the skill's instruction file) can include the step "For slides, start from `assets/slide-template.md`", and that asset is a slide outline:

```markdown
# [Deck title]
## Agenda
## [Section 1]
## [Section 2]
## Next steps
```